**Decision guide: which RailCore skill fits the request**

The RailCore plugin for Claude connects to the RailCore server and comes with three skills for Indian Railways travel: plan-train-journey, travel-day and track-my-trip. Each skill's description states its job and when it should be used, so the request itself points to the right one.

**Is the person still choosing a train?** The fitting skill is plan-train-journey. Given two places and a date, it plans an Indian Railways train journey between them with RailCore. Typical triggers are someone asking which train to take, or asking how to get by train from one Indian city or station to another.

**Is the journey today or tomorrow?** That situation belongs to travel-day, which helps a passenger on the day they ride an Indian Railways train and works from their PNR. It is intended for a person who says they are travelling today or tomorrow, or who asks where their train is.

**Does the person want to hear about changes?** For that, track-my-trip tracks an Indian Railways PNR with RailCore and the person gets alerts when the PNR's status, chart or platform changes. The same skill handles two housekeeping requests: listing the trips the person tracks, and stopping the tracking of one of them.

**The input is a useful clue.** Two places and a date point to plan-train-journey. A PNR points to one of the other two skills: travel-day for help on the day of the journey, and track-my-trip for alerts about changes.